**Uploading a plugin whose settings.json sets a status line**

When a plugin uploaded to Claude for Government has a `settings.json` file that configures a status line, the upload asks for an extra confirmation. Only two kinds of entry in that file are exempt from the rule: a `$schema` reference and the plugin's default agent. Any other entry triggers the prompt, which is called the Runs code confirmation. This rule took effect with release 2026.09.11.1.